Parallel tool use, in which a Claude API response calls several independent tools at once, can be disabled by application code. Anyone tuning an agent loop for latency should check that the code doesn't turn it off. Even with parallel calls allowed, concurrent execution doesn't suit every tool: those with side effects, or those that have to run in a particular order, may need to stay sequential.